# Practice problems: version history and redaction in Managed Agents memory

These exercises use the Python SDK with memory stores, a beta feature of Claude Managed Agents. A memory version is the immutable snapshot that each change to a memory creates. Assume `client` is the SDK client, `store` a memory store and `mem` a live memory in it.

```python
versions = client.beta.memory_stores.memory_versions.list(
    store.id,
    memory_id=mem.id,
)
version_id = versions.data[1].id

version = client.beta.memory_stores.memory_versions.retrieve(
    version_id,
    memory_store_id=store.id,
)
print(version.content)

client.beta.memory_stores.memory_versions.redact(
    version_id,
    memory_store_id=store.id,
)
```

**Problem 1. Which version does `version_id` identify?**
The second most recent version of `mem`. The list is ordered newest first, and `memory_id=mem.id` restricts it to that one memory.

**Problem 2. What changes if `memory_id` is removed?**
The call returns history for the entire store, still newest first. Index 1 may then belong to another memory.

**Problem 3. Why retrieve the version before redacting it?**
Retrieval returns the list fields plus the full `content` body, so the text can be checked before it is scrubbed.

**Problem 4. The text to remove sits in the newest version. Can the code redact `versions.data[0].id`?**
No. The current head of a live memory can't be redacted. First write a new version or delete the memory, and then redact the old version.

**Problem 5. What remains after the final call?**
The audit trail remains: who did what, and when. The historical version's content is gone. That combination serves compliance work such as removing leaked secrets or PII, or fulfilling a user deletion request.

**Problem 6. Would deleting `mem` have removed its history instead?**
No. Versions belong to the store, so deleting a memory leaves its versions in place.